**How can I tell, turn by turn, whether Claude Code is actually hitting the prompt cache?**

Watch two token counts that the API reports on every response. `cache_creation_input_tokens` is the number of tokens written to the cache on that turn, billed at the cache write rate. `cache_read_input_tokens` is the number served from the cache on that turn, billed at the model's cached token rate, which is lower than the standard input rate.

In Claude Code, the most direct way to see both values live is a statusline script that reads the `current_usage` object. Both counts describe a single turn, so a status line showing them lets you compare what each request reused with what it had to write.